An optometry chain's intake tool removes patient names from prompt text before calling the Claude API. It then attaches a scanned referral PDF and a retinal image, both saved under the patient's surname. The developer believes that the requests are now free of patient data.

They aren't. Protected health information (PHI) includes any individually identifiable health information, and in the Claude API it typically appears in three places:

* Message content, meaning prompts and Claude's responses
* Attached files, such as images and PDFs
* File names or metadata associated with message content

The scrubber handles only the prompt half of the first item. The attachments, their file names, and a response that quotes the referral can all still carry PHI. For an organization that handles PHI, the arrangement to use is HIPAA readiness: supported Claude API features, a signed Business Associate Agreement (BAA), and a HIPAA-enabled organization.